A build engineer, Hana, has a nightly script that calls Claude Code with `-p`. Its output warns that the project's `permissions.allow` entries are being ignored because `this workspace has not been trusted`. She keeps waiting for a prompt to approve, and none comes.

Claude Code offers two ways to trust the workspace. The first is to run `claude` interactively in that directory and accept the trust dialog. In non-interactive mode, which is what `-p` selects, no dialog is shown, so a script can't take that route. The second way fits Hana's case: she sets the `hasTrustDialogAccepted` entry in `~/.claude.json`. The warning prints the entry in this form:

```text
projects["/Users/you/project"].hasTrustDialogAccepted: true
```

The path shown here is an example. Hana has to use the exact `projects` key that her own message prints.